**We restrict models with `availableModels`. If I ask for `opus` teammates in a Claude Code agent team and the allowlist blocks that alias, what do they run on?**

The provider determines the result. Claude Code checks the model it selects for each teammate in an experimental agent team against any `availableModels` allowlist. `opus` is a family alias, and on the Anthropic API and Claude Platform on AWS a blocked family alias is replaced by the newest version of that family that the allowlist permits.

On providers with provider-specific model IDs, this substitution doesn't operate. There, and whenever the family has no permitted version, the teammate runs on the lead session's model instead. If `CLAUDE_CODE_SUBAGENT_MODEL` is set, Claude Code tries that model first, under the same rules.